`anthropic-beta: analytics-usage-cost-2026-08-24` is the header that curl must send on every request to Claude Platform's Usage and Cost Analytics API (beta). The command also needs `--globoff`, because parameter names such as `group_by[]` contain brackets.

```bash
curl --globoff \
  "https://api.anthropic.com/v1/organizations/analytics/usage?starting_at=$STARTING_AT&group_by[]=model" \
  -H "x-api-key: $ANTHROPIC_API_KEY" \
  -H "anthropic-beta: analytics-usage-cost-2026-08-24"
```

The Anthropic SDKs and the `ant` CLI add this header themselves and also retrieve later pages. The PHP SDK pages through `pagingEachItem()`, and the Ruby SDK through `auto_paging_each`.